An on-call engineer for a customer-survey product is debugging a Claude Managed Agents session, a single run of the team's agent, that was supposed to write a summary report. She wants to see from her terminal which files belong to that run, without writing a script.

The `ant` CLI can list them with `ant beta:files list --scope-id`, given the session's ID. She must also add `--beta managed-agents-2026-04-01`:

```sh
ant beta:files list --scope-id "$SESSION_ID" --beta managed-agents-2026-04-01
```

Here `$SESSION_ID` is a shell variable holding the session's ID. The extra flag is needed because Managed Agents is in beta, and filtering a file listing by scope ID requires the `managed-agents-2026-04-01` beta header. This is an exception: the Files API itself is out of beta and otherwise needs no beta header.